**Q: One of my tool calls is really slow. Can a Claude Managed Agents agent carry on and reply to my users in the meantime?**

Yes, the feature for this is async tools. In Claude Managed Agents (beta), async tools let the agent keep working and answer messages while slow tool calls are still running.

You turn this on per session by setting `async_tools` when you create the session, a session being one run of a previously created agent. Your client has a matching job. The session streams events back to you, and you answer each call as its event arrives, so write the event handler to deal with calls one by one as they show up.